`thread.send(...)` drives a message thread (beta, Claude Messages API) in the Python `anthropic` SDK, 2.2.0 or later. The `thread` object comes from `client.beta.messages.thread(...)`, which makes no API call. The first `send` creates the thread; each one after that continues it and returns a reply with ordinary `content` blocks. `cache_control` is optional and caches each turn.

```python
import anthropic

client = anthropic.Anthropic()

thread = client.beta.messages.thread(
    model="claude-opus-5-6",
    max_tokens=16000,
    cache_control={"type": "ephemeral"},
    system="You are a travel assistant. Keep replies short.",
)

thread.send({"role": "user", "content": "I am planning a week in Lisbon."})
reply = thread.send({"role": "user", "content": "What should I see first?"})

for block in reply.content:
    if block.type == "text":
        print(block.text)
```